A renamed GitHub repository can show up under an outdated name in the Compliance API's `ccr_agent_proxy_profile_created` activity, the creation record of a Claude Code agent proxy profile. The owner/name strings in a `github_access` entry's `repos` array, filled in when `access_mode` is "list", are only display labels resolved at recording time. If a name is unavailable, the numeric repository ID takes its place. Enforcement does not rely on those labels. Access is checked against the authoritative numeric IDs of the read-write repositories, which appear in matching order in `repo_ids`.